**Accepted advisors for Haiku 4.5, Sonnet 4.6, Opus 4.6, Sonnet 5 and Haiku 5.5**

The advisor tool in Claude Code, which is deprecated, lets the main model consult a second model that ranks at or above it. The lower-ranked main models accept these advisors:

| Main model | Accepted advisors |
| - | - |
| Haiku 4.5 or Sonnet 4.6 | Fable, Opus, Sonnet, Haiku 5.5 |
| Opus 4.6 | Fable, Opus, Sonnet 5 or later, Haiku 5.5 |
| Sonnet 5 or Haiku 5.5 | Fable, Opus 4.7 or later, Sonnet 5 or later, Haiku 5.5 |

Haiku 5.5 in either role needs Claude Code v2.1.293 or later, and Fable needs Fable access.